Ten seconds is the polling interval that the Zoom plugin's Meeting SDK Linux guide uses to watch meeting quality and raise alerts on problems. A GLib timer schedules the check:

```cpp
g_timeout_add_seconds(10, check_quality, nullptr);
```

Returning `TRUE` from `check_quality` keeps the loop going. The metrics are read from the object that `meeting_service->GetMeetingInfo()` returns. In the guide, this design appears as Scenario 4, the Monitoring & Quality Bot.